When the official plugin marketplace is missing from Claude Code, running `claude plugin marketplace add anthropics/claude-plugins-official` registers it, whenever you choose. One cause of the gap is an earlier interactive session that skipped the automatic registration, a step Claude Code won't attempt again even once the responsible variable is gone. That environment variable is `CLAUDE_CODE_DISABLE_OFFICIAL_MARKETPLACE_AUTOINSTALL`, and a value of `1` turns the automatic registration off:

```bash
export CLAUDE_CODE_DISABLE_OFFICIAL_MARKETPLACE_AUTOINSTALL=1
claude
```